**As our Agent Skill library grew, Claude began missing Skills that clearly apply. Is there a safe number to load at once?**

Find your number by measuring. Each Agent Skill's metadata, its name and description, competes for attention in the system prompt. With too many Skills active, Claude might fail to select the right Skill or miss relevant ones entirely, which matches what you're seeing. The general guideline is to limit how many Skills are loaded simultaneously. Use your evaluation suite to measure recall accuracy (how reliably the right Skill gets picked) as you add Skills, and stop adding when performance degrades. Separately, Claude API requests have a hard maximum of 20 Skills each.